# Troubleshooting: an MCP server can't use URL elicitation in Claude Code

Elicitation is how an MCP server asks the user for structured input in the middle of a task. Form mode shows fields that the server defines. URL mode asks to open a link in the browser, for a flow such as sign-in. A server learns which modes it may request from the client capabilities that Claude Code sends when it connects.

**Symptom: the server is offered form mode only.**

Check the protocol revision and the type of connection.

| Connection | What Claude Code declares | Modes allowed |
| :- | :- | :- |
| MCP protocol revision 2026-07-28 | `elicitation: {form: {}, url: {}}` | Form and URL |
| Revision 2025-11-25 or older, to a stdio, `sse`, `http`, or `ws` server in the user's Claude Code MCP configuration, on Claude Code v2.1.287 or later | `elicitation: {form: {}, url: {}}` | Form and URL |
| Other connections on revision 2025-11-25 or older, such as claude.ai connectors | `elicitation: {}` | Form only |

A server reached as a claude.ai connector on an earlier revision falls in the last row, so it can send form requests but not URL requests. If the server is on an earlier revision and sits in the user's own MCP configuration, confirm that Claude Code is v2.1.287 or later, because the two-mode declaration on those connections depends on that version.

**Symptom: the server refuses what Claude Code declares.**

Look at the SDK that the server is built on. A server that uses Java MCP SDK 0.17.0 or earlier can reject a declaration containing `form` and `url`, which is what the first two rows send. Claude Code's documentation treats this problem under the title "MCP server rejected the elicitation capability".